# Decision guide: call the API directly or use an MCP Server?

An application that lets Claude work with an outside service needs tools for that service, and each tool needs a schema and a function. The choice between direct API calls and a Model Context Protocol (MCP) Server determines who writes them.

**Option 1: call the service's API directly.** Having an API available does not remove the tool-writing work. You still author the tool schemas and the function implementations yourself.

**Option 2: connect to an MCP Server.** An MCP Server wraps an outside service, for example a database, AWS, or GitHub, and offers ready-made tools that Claude can use. The schemas and functions arrive already defined, which saves development time.

## Questions to ask

1. *Will Claude use tools either way?* Yes. Direct tool use and MCP both involve Claude using tools, so that point does not separate the options.
2. *How much do you want to author?* Direct tool use leaves everything to you. An MCP Server supplies the definitions and implementations, which dramatically reduces the development work on your end.
3. *Who might have written a server for this service?* Anyone can create an MCP Server implementation. Service providers often make official ones for their own products. AWS, for instance, might release an official MCP Server with tools for its various services.

## Summary

| | Direct API calls | MCP Server |
|---|---|---|
| Author of tool schemas | You | The server's author |
| Author of tool functions | You | The server's author |
| Claude uses tools | Yes | Yes |